Three complaints reach the developer of a wedding photography studio's assistant in one week. Shoot summaries arrive in no fixed layout, gallery captions have the wrong tone, and a request to change an existing brochure was handled as if it were a new one.

Each complaint matches a common pattern for authoring Agent Skills, the `SKILL.md` instructions that Claude reads when they are relevant. The template pattern supplies the output format, as strict or as loose as needed, which suits the summaries. The examples pattern supplies input/output pairs, which convey style and level of detail more clearly than descriptions alone, so it suits the captions. The conditional workflow pattern guides Claude through decision points, and it handles the brochure:

```markdown
**Creating new content?** → Follow "Creation workflow" below
**Editing existing content?** → Follow "Editing workflow" below
```

Layout problems point to a template, style problems to examples, and wrong-path problems to a branch.